`messages.{i}` is the prefix of a Claude API 400 error about effort, and it identifies the message that caused the failure:

```text
messages.{i}: output_config.effort '{level}' differs from the '{current}' in effect before it; effort cannot change when thinking is disabled on this model. Use effort '{current}', or enable thinking.
```

`{level}` is the effort that the message's per-message change asked for, and `{current}` is the effort that applied before it. The two differ while thinking is off, through `"disabled"` or through `"between_tools"` on Claude Sonnet 5.5. Delete that change or use adaptive thinking.